Print shops buy a prepress assistant from a small vendor. It has a chat window built on the Messages API and a job-checking agent built on Managed Agents, and both read the vendor's color guides. The developer wants a list of deployments where neither half needs changing.

Both halves pass the guides as `search_result` content blocks, text passages tagged with a `source` and `title`. Three platforms share identical availability for them: the Claude API, Claude Platform on AWS and Claude Models on Google Cloud (Anthropic managed). On each, the blocks work in the Messages API and in Managed Agents, with all models.

The API rules differ between the halves. The chat window may put blocks in user messages or tool results. The agent may use tool results only, must include `citations` with `enabled` set to `true`, and gets no citations in `agent.message` events.